**`memory_20250818` in the Claude Cookbook agent loop**

`memory_20250818` is the `type` in the memory tool spec that the Claude Cookbook's context engineering agent loop (Python) uses, paired with the name `memory`. Memory lets an agent write notes to persistent external storage. The loop appends this spec to `tools` only when the caller supplies a memory handler, so baseline, tool-result clearing and compaction runs never receive the memory tool.

```python
MEMORY_TOOL_SPEC = {"type": "memory_20250818", "name": "memory"}

tools = list(BASE_TOOLS)
if memory_handler is not None:
    tools.append(MEMORY_TOOL_SPEC)
```